**Five-minute caches on a Claude subscription**

Being on a Claude subscription does not give every Claude Code request a one-hour prompt cache. Claude Code sorts requests into two TTL buckets, the main conversation and everything else, and the one-hour default within plan usage goes to the main conversation plus a small set of server-controlled helper requests. Subagent requests belong to the second bucket, so their cache lasts five minutes unless you pick a longer lifetime. Setting `subagentPromptCacheTtl` to `1h` does that in v2.1.242 or later.